Two separate add-ins get installed when an administrator deploys manifest files that were downloaded under two different names of the same Claude for Government host. The cause is that the add-in's identity follows the host name in the download address. An agency whose host responds to several names prevents the duplicate by choosing a single name and using it for every manifest download of Claude for Microsoft 365, the early access add-in for Excel, Word, and PowerPoint.